The editors at a cooking magazine keep their house style rules in a memory store. Their operations lead wants a scheduled agent to consult those rules while drafting captions, but never to rewrite them.

The setting she needs is `resources.memory_store.access` in the `anthropic_beta_deployment` resource of the Anthropic Terraform provider. It controls the access mode of the mounted memory store and takes one of two values, "read_write" or "read_only". The default is `read_write`, so leaving the attribute out would not protect the rules. Choosing `read_only` mounts the store as a read-only filesystem:

```terraform
memory_store = {
  memory_store_id = "memstore_..."
  access          = "read_only"
}
```

For another deployment that should update the store, she can omit `access` or set it to "read_write" explicitly.